**I looked for a `repository` argument on `client.beta.agents.create` and came up empty. Isn't the repo part of the agent in Claude Managed Agents?**

The repository belongs to the session. In the Managed Agents beta you first create the agent that declares the GitHub MCP server, and then a session brings the agent, an environment and the repository together. In Python:

```python
session = client.beta.sessions.create(
    agent=agent.id,
    environment_id=environment.id,
    resources=[
        {
            "type": "github_repository",
            "url": "https://github.com/org/repo",
            "mount_path": "/workspace/repo",
            "authorization_token": "ghp_your_github_token",
        },
    ],
)
```

Here `agent` and `environment` are objects you created earlier. The `resources` entry mounts the repository at `/workspace/repo` in the session sandbox, and `authorization_token` supplies the GitHub token for cloning and pushing. With a `limited` environment, this call returns a 400 error unless the MCP server's host is in `allowed_hosts` or `allow_mcp_servers` is `true`.